**How do I log someone in to my website when it's embedded in an MCP App in Claude?**

Pass a token through the view, the app UI around the `<iframe>`:

1. Add a server tool that returns a short-lived, single-use token, with `_meta.ui.visibility` set to `["app"]`.
2. Call it from the view with `app.callServerTool()`.
3. Send the token to the frame with `postMessage`, targeting the site's exact origin.
4. On the site, verify that `event.origin` is `https://` followed by your connector's sandbox host under `claudemcpcontent.com`.
5. Send the token to your server, which exchanges it for a session only if the `Origin` header is the site's own origin.

`visibility` doesn't keep the token secret. A client can still let the model call the tool, and anyone who gets the token from the conversation can exchange it until it expires.